**Design note: building a Claude artifact that other people will open**

An artifact can behave differently for its audience than for its creator. Four design choices decide how much.

*Connected apps.* A shared artifact pulls data through the viewer's connections, not the creator's. Where a viewer lacks access to a data source, that part displays an error in place of your data. One exception exists: a Claude Data dashboard shared with live sharing shows people in your organization results from your connection. For guests invited by email from outside the organization (beta; Pro, Max, Ultra, Team, Enterprise), parts that use your connectors don't work.

*Features that use Claude.* These may not work for invited outside guests. They don't work for someone who opens an "Anyone with the link" artifact from outside your organization or without signing in, and the same goes for connected-app parts; such visitors also can't see or add comments. On Pro, Max, and Ultra plans, everyone except you counts as outside. If guests need Claude's help, a doc or sheet fits, because invitees can ask their own Claude to work on it within the access you granted.

*Saved information.* Some artifacts store information visible to everyone who opens them, such as the items in a shared tracker. Check for shared storage before entering anything sensitive. Outsiders with the link can read that information once signed in to Claude but can't alter it. Signed-out visitors can't see it, so an artifact that keeps most of its content there looks nearly or entirely empty to them.

*Websites and uploads.* "Anyone with the link" isn't available for an artifact that connects to other websites, or for one with an uploaded file that is still being checked or didn't pass.